A QA engineer, Wen, is testing an agent that saves notes about datasets. The helper she has been using runs from question to final answer in one go, and she wants to pause after each exchange to inspect the result and decide what happens next.

She is working in the Claude Cookbook's Python notebook on memory and context management with Claude Sonnet 4.6, where `demo_helpers.py` offers two ways to drive a conversation. The first, `run_conversation_loop()`, calls Claude's API with the memory tool enabled (the tool that lets Claude keep files under `/memories`), executes the memory operations, and repeats until Claude stops using tools. The second, `run_conversation_turn()`, works the same way but returns after one API call.

```python
from memory_demo.demo_helpers import run_conversation_turn
```

Because Wen needs fine-grained control over every turn, `run_conversation_turn()` is the one that suits her. The notebook's own Example 3 uses it.